**Turning off a model or capping effort in Claude Code with nothing to deploy**

An administrator on a Claude Enterprise plan can switch off a particular model for Claude Code directly from the organization's admin settings, provided members sign in through claude.ai or the Anthropic API. The control for this is organization model restrictions, which the server enforces. Capping how high the effort level can go for each role is handled by a second control, organization effort limits. Sessions on Amazon Bedrock, Google Cloud's Agent Platform, Microsoft Foundry, and Claude Platform on AWS fall outside the reach of both.